Working groups and interest groups are how the Model Context Protocol (MCP) project organizes its protocol work. Their meetings are open to anyone, and the calendar at meet.modelcontextprotocol.io lists them. A person needs neither an invitation nor a project role to attend or to speak. The same openness applies to commenting on a pull request and to opening an issue. One preparation is asked of attendees: read the Antitrust Policy before joining a meeting.